A university runs many departmental workspaces under Slack Enterprise Grid, and Gabriel is drafting the rollout plan for bringing Claude into them. He needs to know who does what, and in which order.

Claude Tag, which lets people mention `@Claude` in Slack, takes two Slack actions on Enterprise Grid instead of one. First, a Slack Org Owner or Org Admin installs the Claude app once for the entire Slack organization. Second, that admin adds the installed app to each workspace where people will use Claude. The last step happens on the Claude side: an Owner in the university's Claude organization pairs the whole Grid, linking it to that organization, with a single Grid-wide pairing code. Gabriel's plan therefore needs a Slack Org Owner or Org Admin and a Claude organization Owner.